An office administrator at a small engineering firm is scheduling the final two weeks before a federal bid is due. Her calendar has writing and review on it, but nothing about getting the director to sign.

Signing needs its own place on that calendar, according to the grant-rfp-writer skill in Anthropic's small-business plugin. Its gotchas file says signature routing, the work of getting documents to the people who must sign them, "gets counted backwards from the deadline like any other task."

The file's bad example shows the cost: a team writes a strong technical approach, then discovers on submission day that form SF-33 needs a wet signature, one made by hand in ink, and the director is out of town. A missing required form scores zero however good the narrative is. Listing every requirement in a compliance matrix before drafting is the approach the skill recommends instead.